**`allowed_domains` or `blocked_domains`: two list types, one per entry**

`allowed_domains` is an exclusive list: a `web_search` or `web_fetch` tool in Claude Managed Agents (beta header `managed-agents-2026-04-01`) can reach only the hosts it names. `blocked_domains` works the other way around and names hosts the tool cannot reach. A single config entry in the agent toolset takes one of them. This Python SDK entry sets both:

```python
{
    "name": "web_fetch",
    "allowed_domains": ["example.com"],
    "blocked_domains": ["ads.example.com"],
}
```

The API refuses it with a 400 `invalid_request_error` whose message includes `Only one of allowed_domains or blocked_domains may be set.`